**My test asserts on the summary response and passes every time. A reviewer says I'm checking the wrong call. Am I?**

Your reviewer is right. With Claude API compaction (beta, header `compact-2026-09-04`), the response that carries the summary says nothing about whether thinking in the kept turns, the ones that follow the compaction block, remains valid. On a model that runs the preserved-thinking prefix check, such as Claude Fable 5.1, the answer comes from the first request after the swap.

Move your assertion there. Send the block, the kept turn and a new `user` message with `thinking.block_binding.prefix_mismatch_behavior` set to `"error"`, which also needs the `thinking-binding-controls-2026-08-01` header. A 200 with an empty `input_transformations` array means the thinking held.